**Q: I turned on the Claude Code sandbox, and I figured commands can now only see my project folder. Is that how it works?**

No, reads are much broader than that. By default, sandboxed commands in Claude Code can read most of the filesystem, and that includes credential files other than those hidden by default. Writes go to paths such as:

- The working directory
- The per-user temp directory
- `/tmp/claude`
- Directories added with `--add-dir`, `/add-dir`, or `permissions.additionalDirectories`

These limits apply while `sandbox.filesystem` is unset. To hide a file from sandboxed commands, list it under `denyRead` in that object, and to permit writes somewhere else, list the path under `allowWrite`.